**policy-monitor drafts but does not edit**

The `policy-monitor` skill in the `ai-governance-legal` plugin (anthropics/claude-for-legal) does not update the AI policy itself. It drafts suggested language and flags decisions, and a human reviews and approves every change. The use case registry, which holds the status of AI use cases, is treated the same way: the skill does not update it automatically, but flags registry gaps and drafts entries for human review before they are added.